**The Claude Tag credential store**

The credential store keeps the credentials of the connectors an admin added for Claude Tag. After a credential is saved, it is never displayed again. Provisioned credentials are not placed in the session sandbox where Claude runs code for a Slack thread. Instead Agent Proxy, the network boundary around the sandbox, retrieves a matching credential only at the moment of injection and attaches it to the outbound request outside the sandbox.